A small architecture practice runs its Claude Enterprise MCP tunnel on one server with Docker Compose. The `data/` directory may have been exposed, and the developer wants a record of recent activity before the containers come down.

Saving the logs is the engineer's opening move in the compromise response, limited to 1 minute. From the install's deployment directory, run:

```bash
(umask 077; docker compose logs --timestamps > ~/tunnel-logs.txt)
```

That directory may have started more than one project. If `docker compose ls -a` lists others from it, repeat the command for each, placing `-p <name>` ahead of `logs` and choosing a new file name:

```bash
(umask 077; docker compose -p <name> logs --timestamps > ~/tunnel-logs-2.txt)
```

Each file can contain sensitive data and should be copied to a safe system, as long as the copy doesn't delay stopping the stack.